More than 2,000 is the figure Anthropic gave, on September 23, 2026, for the connectors and plugins that customers could choose from that day. The examples it cited were Atlassian, Google, Microsoft, Notion and Salesforce, among others. Teams using Claude find and add these connectors and plugins through the Claude Marketplace, which went live on the same date.